**Claude Sonnet 5 `high` corresponds roughly to Claude Sonnet 4.6 `max`**

`high`, the default level of the Claude API effort parameter on Claude Sonnet 5, gives intelligence comparable to Claude Sonnet 4.6 running at `max`. The correspondence is a rough guide for migration, not an exact equivalence. It shows that a shared label does not imply a shared level of intelligence across these two versions. For benchmarking, the advice is to match configurations by the thinking length actually observed, and to disregard the effort names.